`client.messages.batches.create()` starts a Message Batch, which is an array of Messages API requests submitted for batch processing. In the Anthropic TypeScript SDK it takes `{ requests: [...] }`. Every object in the array carries a `custom_id` that identifies it and a `params` object that is exactly what a standard Messages API request would contain.

```typescript
const client = new Anthropic();

const batch = await client.messages.batches.create({
  requests: [
    {
      custom_id: "review-1",
      params: {
        model: "claude-opus-5-6",
        max_tokens: 1024,
        messages: [{ role: "user", content: "Classify this review: great battery life" }]
      }
    },
    {
      custom_id: "review-2",
      params: {
        model: "claude-opus-5-6",
        max_tokens: 1024,
        messages: [{ role: "user", content: "Classify this review: screen cracked" }]
      }
    }
  ]
});
```